**Sonnet is smart enough to hold off on the advisor until it's ready, even if I remind it early, right?**

Usually it won't wait. In Anthropic's tests of the advisor tool (beta), a nudge at turn 2 led 74 percent of nudged attempts on Sonnet executors to call the advisor immediately. For Claude Haiku 4.5 the figure was 98 percent. The nudge is a user message telling the executor, the model doing the work, to consult the stronger advisor model. Since it tends to produce a call on the spot, that call may come before the executor has gathered context and may displace a better-timed one. Measure when your executor first calls the advisor before adding the reminder, and if it reliably starts at turn N, nudge after N.